A developer is adding a red Stop button to a website builder, where an agent rewrites pages on request. The backend is TypeScript, and the button's handler needs a single call that halts the work in progress.

In Claude Managed Agents, halting is done by sending the session a `user.interrupt` event through the same beta method used for other events:

```ts
await client.beta.sessions.events.send(sessionId, {
  events: [{ type: 'user.interrupt' }],
});
```

The session ID is the first argument, and the second holds an `events` array containing the interrupt. The event goes ahead of any pending user messages, the agent stops mid-task, and the session becomes `idle`, unless it is paused at its budget, where the interrupt is ignored. In a multiagent session, omitting `session_thread_id` interrupts every non-archived thread, including the primary. Passing `session_thread_id` stops one thread.